UpHome Control, a read-only Claude plugin for UpHome customers in the European Union, includes three components. The first is the Uphome Control connector, which connects to ai.up.homes. The second is a skill named "control", which covers how to answer questions about UpHome projects, buildings, apartments, controllers, heating zones and meters with that connector. The third is the /project-health command, which gives a weekly health report for one UpHome project.